Check the model and the request body when a compacting Claude API message thread is rejected with status 400. Claude Haiku 4.5, Claude Sonnet 4.5, and Claude Opus 4.5 don't support threshold compaction (beta header `compact-2026-01-12`), so asking them for it fails. On a supported model such as `claude-opus-5-6`, see whether the messages include a `compaction` summary block. Every request that contains one must also carry the `compact_20260112` edit.